**Q: I'm listing chats across the whole organization with the Claude API. Can I filter on when chats were updated but keep them sorted by when they were created?**

No. On `GET /v1/compliance/apps/chats`, a request without `user_ids[]` is an org-wide query, and in that case any time filter must match the sort key. The `created_at.*` filters require `order_by=created_at`, and the `updated_at.*` filters require `order_by=updated_at`.

Watch the default here. `order_by` is `created_at` unless you set it, so an org-wide `updated_at.*` filter needs the sort key stated explicitly. Both of these requests pair the filter and sort key correctly:

```http
GET /v1/compliance/apps/chats?created_at.gte=2026-01-01T00:00:00Z
GET /v1/compliance/apps/chats?order_by=updated_at&updated_at.gte=2026-01-01T00:00:00Z
```